**Q: My understanding is that when a system isn't in the Claude for Manufacturing registry, onboarding only trusts search results that trace back to the vendor. Is that right?**

That's right. When a system has no row in the plugin's registry of known systems, the connector options step of the `onboarding` skill tells Claude to search for a vendor-published MCP server. A result is accepted only if it is on the vendor's own domain or linked from the vendor's own documentation.

For an accepted result, the step reports the vendor, the URL and the documentation page the URL came from. It also reports any beta, preview or labs label, worded exactly as the vendor states it.